# Design note: what an Owner controls in Claude Science on Team and Enterprise plans

Claude Science reaches users through plugins, each of which packages skills, connectors, and commands to be added to Claude as one unit. Users on Pro, Max, or Ultra plans choose their own sets of these plugins. On Team and Enterprise plans, turning on Claude Science is an Owner's job, and several other matters also sit at the organization level.

## Files

A member's Claude Science files live in the organization's account. The organization's retention policy governs how they are kept, and the organization may be able to access them through data exports.

## Auto-review has two layers, sometimes three

Auto-review has Claude check its work after an analysis in which it ran code.

| Layer | Who acts | Setting |
|---|---|---|
| Organization | Owner | **Auto-review for Claude Science sessions**, under **Organization settings > Claude Science** (claude.ai/admin-settings/claude-science) |
| Role, only for Enterprise organizations with custom roles | Set per role | **Auto-review**, under **Claude Science in Claude** |
| Member | Each member | Turns on auto-review for themselves |

The organization setting is off by default. Enabling it grants permission, and members then opt in one by one. Where an Enterprise organization uses custom roles, the role setting is needed in addition to the organization setting, for the roles that need the feature.

Two cautions apply before rollout. Members who turn auto-review on use up usage faster, which can increase the organization's spend. Availability is also incomplete, as not every Enterprise organization has auto-review yet. Members without access can still run the Reviewer on demand.